A museum's visitor guide answers questions by calling tools for opening hours and gallery maps, and its developer wants each intermediate step to appear on the lobby screen while Claude works. The tool runner, a beta SDK helper that runs tools and manages the conversation, leaves room for this because every iteration follows the same order. First the runner sends its current state to the Messages API. Next it yields the response message to your loop body, which can read it and, optionally, change the runner's state before the next API call. When the body returns, the runner checks whether its message history was modified. In the Python SDK:

```python
runner = client.beta.messages.tool_runner(
    model="claude-opus-5-6",
    max_tokens=1024,
    tools=[get_hours, find_gallery],
    messages=[{"role": "user", "content": "Where are the fossils?"}],
)

for message in runner:
    for block in message.content:
        if block.type == "text":
            print(block.text)
```